An API reference, in one suggested knowledge base layout, is filed under Integrations, next to a separate subcategory for each individual integration. The same layout divides Features & How-tos by feature area, one subcategory apiece, and places Account setup, First-time configuration and Quick start guides under Getting Started. These placements belong to the category structure proposed by /kb-article, the article-drafting skill of the customer-support plugin in Anthropic's knowledge-work-plugins repository.